**An agent that spends its time going back and forth**

A finance dashboard uses Claude to compare expenses across dozens of departments. The developer exposed a tool that fetches one department's figures. Each fetch means another round trip to the model: Claude asks, the app answers, and Claude asks again for the next department.

Programmatic tool calling on Claude Platform targets this repeated exchange. It lets Claude call your tools from code that runs in the code execution container, instead of making one model round trip for each call. The tool is still the developer's own department lookup. What changes is where the calls come from. Claude can invoke the lookup from its code in the container for department after department, so the number of model round trips no longer has to match the number of fetches.